**Approval and asking first in Claude Code 2.1.300**

A group of changes in the Claude Code 2.1.300 changelog deals with when an action goes ahead and who agrees to it.

Hooks are the first case. A PreToolUse or PermissionRequest hook may hand back `updatedInput` for a tool call, and that input now receives the same validation as input written by Claude. Keys that are unknown get dropped, and input the tool rejects results in a denied call. Cowork cloud sessions add a limit of their own for `PermissionRequest` hooks: when an allow includes a `setMode` update, that update is ignored, although everything else in the approval takes effect.

Workflows are the second case. A background session that has carried a workflow over no longer runs it from the handoff file. It resumes the workflow through the Workflow tool's approval.

Two skills also wait for the user. Under the `claude-api` skill, Managed Agents sessions stay in place unless the user asks to archive or delete them. When the built-in `plugin-authoring` skill helps share a mod, Claude scans the mod's files for keys before it opens them, and it asks before scanning any folder outside the project.

Claude Tag carries the pattern into Slack. For a connector action that needs a user's approval, Claude posts a private card in the thread offering Allow once or Deny, so it asks instead of refusing. Others in the thread see only that Claude is waiting on that user.